The Solve Intelligence plugin for Claude offers search across four kinds of material, according to its Claude marketplace listing. The first is patent and non-patent literature. The second is legal texts and case law, the third is SEP technical standards, and the fourth is the open web. These searches are part of the patent workflows that the plugin brings directly into Claude.